An operator of a self-hosted Claude Managed Agents server tries to start a session with an agent that uses web tools and gets a `400` response. Saving that same agent produces a `400` too. Both refusals continue for as long as the agent's configuration and the server's configuration disagree, and the closing words of the message say what the disagreement is. The server configuration involved is `web_tools`: either bring the agent in line with it or change it to accept the agent.